# How to Download a Claude-Generated File with curl

These steps use the Claude API's Compliance API to fetch a file that the assistant created via tool use in a Claude chat.

**1. Find the file's id.** Call `GET /v1/compliance/apps/chats/{claude_chat_id}/messages` for the chat in question, replacing `{claude_chat_id}` with that chat's id. Look in the response for `chat_messages[].generated_files[].id`. Each value in that field identifies one generated file.

**2. Copy the id exactly.** The id is meant to be handled as an opaque string, which means you pass it along without parsing it, trimming it or rebuilding it. There is no need to filter the list by format either, because the download endpoint accepts every id that the messages response lists.

**3. Set two environment variables.** Put the file id in `CLAUDE_GEN_FILE_ID` and your Compliance API key in `ANTHROPIC_COMPLIANCE_API_KEY`.

**4. Send the request.**

```bash
curl https://api.anthropic.com/v1/compliance/apps/chats/generated-files/$CLAUDE_GEN_FILE_ID/content \
    -H 'anthropic-version: 2026-10-21' \
    -H "Authorization: Bearer $ANTHROPIC_COMPLIANCE_API_KEY"
```

Two headers go out with this command. The key travels as a bearer token in `Authorization: Bearer $ANTHROPIC_COMPLIANCE_API_KEY`, and `anthropic-version` carries the value `2026-10-21`. The authorization header is wrapped in double quotes so that the shell expands the variable, while the version header has no variable and uses single quotes.

Note the spelling difference between the two steps: the response field is `generated_files` with an underscore, and the URL segment is `generated-files` with a hyphen.